**Daloopa and S&P Global seem redundant for a Claude investment memo. Isn't one enough?**

They do different jobs. In Claude's single-company investment memo workflow, Daloopa supplies the raw financial data, such as revenue, operating margins, free cash flow and segment breakdowns. S&P Global adds competitive positioning through peer comparisons and business relationship mapping, for instance a company's main competitors, major customers and strategic partners.

Combining the two gives the memo both quantitative metrics and competitive context. Each integration has to be enabled in Claude, and using either provider's data may require a separate subscription or API key from that provider.